Looping over six subsidiaries with six credentials was the plan for a security inventory at a shipping and ports group. Then the developer learned that the Enterprise Admin API key already in the vault holds `read:org_audit` and reaches all linked organizations, meaning every Claude Enterprise organization under the group's parent organization.

With that reach, the read-only audit scope does two things across organizations. It can read the Compliance API of every linked organization. It can also read the Plugins API of any linked organization that has access to the Plugins API. If a subsidiary lacks that access, its plugins are not readable, so the inventory marks it as not covered.

The developer keeps using the existing key instead of asking for a fresh one. A new key with `read:org_audit` reaches only the organization it is created in, and only the primary owner can create it.